# How to Work Through an Analysis with the scvi-tools Skill

The scvi-tools skill of the Bio-Research plugin (anthropics/knowledge-work-plugins on GitHub) prescribes a five-step routine for deep learning-based single-cell analysis.

1. **Identify the workflow.** Look up the data type in the skill's model and workflow tables. CITE-seq data, which combines RNA and protein, points to totalVI for multi-modal integration and protein denoising. Data from scATAC-seq points to PeakVI for chromatin accessibility analysis, and multiome data, which combines RNA and ATAC, points to MultiVI for joint modality analysis.

2. **Read the matching reference file.** Detailed steps and code are kept in `references/`. For the three cases above, the files are `citeseq_totalvi.md`, `atac_peakvi.md` and `multiome_multivi.md`. Other workflows are served by `scrna_integration.md`, `spatial_deconvolution.md`, `label_transfer.md`, `scarches_mapping.md`, `batch_correction_sysvi.md` and `rna_velocity_velovi.md`. Formatting data for any model is explained in `data_preparation.md`.

3. **Use the scripts.** The files in `scripts/` save rewriting common code. The skill's example workflow, which trains an scVI model, runs five of them in this order: `validate_adata.py` validates the input, `prepare_data.py` performs quality control and highly variable gene selection, `train_model.py` trains the model, `cluster_embed.py` clusters and visualizes, and `differential_expression.py` runs differential expression.

4. **Resolve setup problems.** For installation or GPU issues, open `references/environment_setup.md`, which also holds version information.

5. **Debug.** Common issues and their solutions are gathered in `references/troubleshooting.md`.